Marketers who want to analyze and manage ad campaigns and social media from within Claude can find a plugin for that work in the Claude marketplace. It covers four kinds of analytics: pay-per-click advertising (PPC), search engine optimization (SEO), ecommerce and social media. The plugin is called Supermetrics Marketing Analytics, and its marketplace page offers the option to add it to Claude.